**What do I gain by picking a named provider tile over Custom OIDC when connecting a workload to the Claude API?**

Prefilled fields. In the Claude Console's **Connect workload** wizard, which sets up Workload Identity Federation, five identity providers have their own tile: GitHub Actions, AWS, Google Cloud, Microsoft Entra ID and Kubernetes. Selecting one prefills the issuer URL pattern and the match fields that the provider's JWTs support, meaning the fields a federation rule can check on an incoming token.

**Custom OIDC** is the choice for any other standards-compliant provider that has no tile, such as Okta or SPIFFE. Use the tile when your provider has one, and Custom OIDC when it doesn't.